**The `Mcp-Session-Id` header under protocol revision 2026-07-28**

`Mcp-Session-Id` has no role in Model Context Protocol (MCP) revision 2026-07-28, because that revision has no sessions. A server that supports only this revision should ignore the header. Where a server accepts older clients as well, it must never treat a session ID as proof of who the caller is.